**Is the MCP server in my Claude Code plugin working?**

When a Claude Code plugin includes an MCP server, defined in the plugin's `.mcp.json` file, you can confirm its health from inside the session. The sign to look for is the server being listed as connected, which is how a healthy one shows up. That status comes from running `/mcp`. A server not shown as connected calls for further troubleshooting.